# Code review: a Python spend report for Claude Enterprise

The submitted function handles parsed replies from the Claude API endpoint List Effective Spend Limits (`GET /v1/organizations/spend_limits/effective`), which is supported for Claude Enterprise organizations and not for Claude Console ones.

```python
def report(status, body):
    if status != 200:
        raise RuntimeError("wrong organization type")
    for row in body:
        print(row["amount"] - row["period_to_date_spend"])
```

**Comment 1: the error branch assumes too much.** Any Claude API method can return the general HTTP errors, and this one is no exception. Only `organization_type_not_supported`, sent with status 400, is particular to this endpoint, and the place to look for it is `error.details.error_code` in the body.

**Comment 2: the body is not a list.** A 200 response is an object holding `data`, the array of rows, and `next_page`, the cursor for the `page` query parameter. Loop over `data` and hand the cursor back to the caller.

**Comment 3: money arrives as strings.** A row can read `"amount": "50000"` and `"period_to_date_spend": "12050.5"` with `"currency": "USD"` and `"period": "daily"`. Subtracting them fails, and `int()` would reject the fractional cent. Both are in the currency's minor unit (cents for USD). `amount` may also be `null`, and spend reads `"0"` when the reading is temporarily unavailable.

```python
from decimal import Decimal

def report(status, body):
    if status != 200:
        details = (body.get("error") or {}).get("details") or {}
        if details.get("error_code") == "organization_type_not_supported":
            raise RuntimeError("Claude Enterprise organizations only")
        raise RuntimeError(f"HTTP error {status}")
    for row in body["data"]:
        if row["amount"] is None:
            continue  # no limit for this period
        left = Decimal(row["amount"]) - Decimal(row["period_to_date_spend"])
        print(row["period"], left, "minor units of", row["currency"])
    return body["next_page"]
```